An agency account director keeps a spreadsheet of client brand kits in Claude and who can use each one, and it's always out of date. Claude already has that list. Settings > Design systems shows your own design systems (saved brand colors, type and components), those shared with you and those shared with your organization. **Manage design systems**, at the foot of the + > Design system menu, opens the same page.

The **Usable by** column says who can use each one, and the default carries a **Default** badge. From the row menu she can open, share, rename or delete her own.

Owners of Team and Enterprise organizations have a further view: Organization settings > Artifacts shows every design system shared with the organization, and they can set or remove the default there. The feature is in beta on Pro, Max, Ultra, Team and Enterprise plans.